**Guaranteeing a planning step on Opus 5.5**

*Our design has the advisor consulted on turn one, pinned through `tool_choice`. Executor is `claude-opus-5-5`. OK?*

That design needs changing, because Claude Opus 5.5 rejects forced `tool_choice`. With the Claude API advisor tool (beta), eight executors (the request's top-level `model`) behave this way: `claude-fable-5-2`, `claude-mythos-5-2`, `claude-fable-5-1`, `claude-mythos-5-1`, `claude-opus-5-6`, `claude-sonnet-5-6`, `claude-opus-5-5` and `claude-sonnet-5-5`.

For these models, leave the forced choice out and nudge the call from the prompt, with wording along these lines:

```
Consult the advisor on your plan before you start the refactor.
```

To see whether the consultation took place, look for an `advisor_tool_result` block in `response.content`.